Kenji manages vendor relationships at an engineering consultancy, and his friend Lena is a freelance developer. Both wanted to get in line for Anthropic's Enterprise Frontier Safeguards (EFS), which pairs zero data retention (ZDR) with safeguards for detecting misuse, and they wondered whether they should fill in the same thing.

Their routes differ. Companies can now apply using the form in the Verification Portal, so Kenji applies there on behalf of his firm. Individuals can register their interest through the form on the claude.com EFS page, at https://claude.com/form/enterprise-frontier-safeguards, which is where Lena goes.

Anthropic warns that completing the form does not guarantee an organization access to the controls. Kenji should not tell his managers that access is secured just because the form went in. For further details, Anthropic asks customers to reach out to their account team.